Picking a billing workspace for an iOS or macOS app that calls the Claude API by attestation is a one-time decision, since the registration can't be moved afterward. The workspace also must not have Anthropic Human Review turned off, or the authentication method won't function there. Both rules apply when creating an app integration for App Attest in the Claude Console.